Yuki owns a small translation agency and notices that one address on her domain is already showing up in Claude outputs. She wants that specific page blocked, and she has been wondering how Anthropic could know the page is hers.

For a URL that already appears in Claude outputs, the site owner emails a request to Anthropic asking to block access to it. This route applies to all content types. The request must include information proving ownership of the URL, which can be any of the following:

- an ICANN registration
- a WHOIS lookup result
- a domain registration payment receipt
- an SSL certificate
- use of a domain-specific email address

Yuki has a mailbox on her agency's own domain, so using that domain-specific address serves as proof. She could instead include the payment receipt from registering the domain.